The cost spreadsheet for a real-estate portal's long-running audit agent has a single column, tokens, and its totals come out short. The agent runs on Claude Managed Agents.

A session's list cost has two components, as Anthropic priced it in its defect-search benchmark: tokens, counted with prompt caching (reuse of repeated context), plus session runtime. The spreadsheet needs a runtime column. It can be small, under 0.2% of a run's cost in Claude Fable 5.2's solo runs.

The token column also needs splitting. Cache writes are priced by duration, and writes with the 1-hour cache duration cost more than 5-minute writes. Pricing everything at 5-minute rates understates any run that used the 1-hour duration. Cache reads need a per-model rate too, because their price differs by model and no single figure holds for all of them.